**Porting from Python to Go. Can't find `tool_choice`. Removed?**

It's still there under a different spelling. `tool_choice` is the Claude API parameter that controls whether Claude must call a tool, and the Python SDK uses that name as written. The Go SDK names it `ToolChoice`, with a capital T, and the C# SDK does the same. In the Java and PHP SDKs the name starts with a lowercase letter: `toolChoice`.

All three spellings refer to one parameter. In Go, then, forcing a tool call on a model that accepts forced tool use, such as Claude Opus 5, means setting the type of `ToolChoice` to `tool` for a tool that you name or `any` for one that Claude picks.